An app that lets users pick among Claude models can verify support for programmatic tool calling (Claude calling tools from code in a code execution container) before it sends any request that uses the feature. The check consists of looking the model up in the Models API and reading a single field from its capabilities, `capabilities.code_execution.supported`.